# An Existing Document as Template: The job-post-builder Rule

The job-post-builder skill belongs to Anthropic's Small Business plugin, which is published in the GitHub repository anthropics/knowledge-work-plugins. The skill works in numbered phases. Three of them produce a hiring document: Phase 3 the job post, Phase 4 the interview guide, and Phase 5 the offer letter. Each of those phases has a matching reference file that describes the components of its document.

An owner who asks for help with hiring may already have a version of one of these documents. A single rule covers that situation in all three phases. When Phase 2 has turned up an existing job post, interview guide or offer letter, the skill instructs Claude to treat that document as the structural template for the new one.

The skill words the principle in two sentences: "The user's format is the source of truth. The reference file is a checklist, not an override." The first sentence settles whose layout wins when the owner's document and the reference file differ. The second limits the role of the reference file, which Claude is to consult for components that might be absent without replacing the owner's structure.

Two reasons are given for this deference. A person who has already settled on a format has usually settled on it for a reason. A silent rewrite, meanwhile, "reads as the skill knowing better." The same reasoning applies whether the document is a job post, a guide for interviewers or a letter to a candidate.